**Q: The Zoom MCP server handed me a resource URL, and fetching it myself gave a `401`. I'm guessing those links still need my token attached?**

That's right. Resource URLs returned by the Zoom MCP server still require the bearer token, the access token that a request presents in its Authorization header. A direct download without it returns `401`. The troubleshooting guide of the Zoom plugin for Claude, in anthropics/knowledge-work-plugins, says to include this header when you fetch the URL directly:

```
Authorization: Bearer YOUR_TOKEN
```

Replace `YOUR_TOKEN` with your own access token. Receiving the URL from an MCP tool call does not remove the need to authenticate the download request itself.